Getting generated code to match how a team actually builds is the goal behind one entry in the Claude marketplace. That entry describes a product that acts as the authoritative source of truth for an organization's development standards and passes them directly to Claude. The product is Tseha (Tseha.io), and the tagline on its listing reads "Your coding standards, live in Claude."